Two different mistakes with a fixed thinking budget end in a Claude API 400. On older models, the budget is equal to or larger than `max_tokens`, and the fix is to keep it strictly below. On Claude Opus 4.7, 4.8, 5, 5.5 and 5.6, Claude Sonnet 5.6, and Claude Fable 5, 5.1 and 5.2, the budget is refused whatever its size, and the request should send `thinking: {type: "adaptive"}` instead. The parameter involved in both cases is `budget_tokens`.